After months of use, a firmware engineer's Claude Code helper has collected a long file of notes about her boards. Lately it recalls the early entries reliably but starts tasks without the ones near the bottom.

The helper is a custom subagent with the `memory` field set, which gives it a persistent directory across conversations as long as auto memory is on. With memory enabled, Claude Code adds two things to the subagent's system prompt. One is a set of instructions for reading and writing to the memory directory. The other is the beginning of `MEMORY.md` from that directory: the first 200 lines or 25KB, whichever comes first.

Content past that limit isn't included in the system prompt. The prompt also instructs the subagent to curate `MEMORY.md` when the file exceeds the limit, and she can ask it to do so when starting a task.